**Project retrospective: the Claude Code dashboard that started a week late**

*Background.* In this illustrative case, a platform team wanted more detail than the basic Analytics dashboard in the Claude Console (`platform.claude.com/spending/claude-code`) offers, and judged the OpenTelemetry integration too complex for the job. The Claude Code Analytics API fits that gap, since it supplies daily aggregated metrics for custom dashboards. The delay came from access questions that nobody asked at kickoff.

*Delay 1: the wrong organization.* Work began under the company's claude.ai Team plan organization. The Admin API isn't available to organizations on that plan, and the Claude Code Analytics API is part of the Admin API. The company also had a Claude Console organization, and the Admin API can be used with that one.

*Delay 2: an individual account.* A contractor tried to prototype from an individual Claude Console account and could not create an Admin API key. Such an account has to set up an organization first, on the Organization settings page at `platform.claude.com/settings/organization`.

*Delay 3: scope that the API does not cover.* Two sister companies asked to be included.

- One uses Claude Platform on AWS. The Claude Code Analytics API is available on the Claude API, so that company views Claude Code usage on the **Usage** page in the Claude Console.
- The other is a Claude Enterprise organization. Claude Code activity for its claude.ai users comes from the Claude Enterprise Analytics API, which takes an Analytics API key in place of an Admin API key.

*Action item.* The kickoff template now asks for plan, account type and platform.